# Worked example: opening Claude Tag to one team first

An Enterprise-plan organization wants its support engineers to use Claude Tag, which is Claude in Slack, while its sales staff wait for a later phase. Priya is a support engineer and Marco is in sales.

**Configuration.** An Owner opens the **Slack** page under **Claude's access > Channels**, selects the **Advanced** tab, and switches on **Restrict to roles with Claude Tag access** under **Access**. Two groups are created at `claude.ai/admin-settings/groups`, one holding Priya's team and one holding Marco's. At `claude.ai/admin-settings/roles`, two custom roles follow: one with the **Claude Tag in Slack** capability on and one with it off. In the role editor, the first role goes to the support group and the second to the sales group. None of Marco's roles grants the capability.

**Marco mentions Claude.** He types `@Claude` with a request in a channel. Claude leaves the request alone. Marco, and no one else, sees a notice explaining that his role doesn't allow Claude Tag and that he should ask his admin for access. Sending a DM produces the same private notice.

**Marco posts without tagging.** This channel is one where Claude sometimes replies to messages that don't mention it. Marco's messages never prompt such a reply.

**Marco joins Priya's thread.** Priya asks Claude about a customer's error, and Marco replies with the customer's account details and adds, "also draft a renewal email." His reply reaches Claude labeled as coming from someone who can't use it. Claude can treat the details as context, but it doesn't act on his reply, so no email gets drafted on his request.